**How the thread helper reacts to `fallback_message`**

`fallback_message` is the entry in `usage.iterations` that tells the SDK thread helper a fallback model answered. Server-side fallback works with message threads (beta) on the Claude API. The helper keeps the response and, on the next turn, sends the full conversation in a create request with your `model` and `fallbacks` unchanged. It doesn't wait for a 404 first. Since the API stores no turn written by a fallback model, this happens on each turn for as long as one keeps answering. Continue requests return after the requested model responds.